**How does Anthropic know that the AWS account asking for Bedrock ZDR actually belongs to us? Is there something I have to enable?**

Yes: outbound identity federation, which lets AWS confirm to Anthropic that the account is yours. When you request zero data retention (ZDR) for end customers on Amazon Bedrock with the AWS CLI, turning it on in the account is the first step:

```bash
aws iam enable-outbound-web-identity-federation
```

AWS may respond with a `FeatureEnabled` error. That only means federation is already on in the account, so continue to the next step, which is the access request itself.